MCP response refusal is how a self-hosted Claude Managed Agents server treats any reply larger than 8 MiB from a Model Context Protocol server, the kind of server that gives agents tools for working in other systems. The server does not pass along a shortened version of such a reply. It refuses the response, and the model reads an error in place of the tool's result. Shortening is the separate treatment that applies to long results the server accepts.